How much warning precedes the retirement of a Claude model? If the model was publicly released, 60 days is the minimum Anthropic gives. Claude API customers actively deploying the model hear about it by email. A team on a cloud platform, even an Anthropic-operated one such as Microsoft Foundry, needs to check the applicable dates itself rather than wait for a message. The public announcement is posted on Anthropic's model deprecations page.